**Q: How does Claude learn that my Claude Code channel has a way to reply, and which arguments to give it?**

At startup, Claude queries your server's `ListToolsRequestSchema` handler to discover its tools. The `inputSchema` you return tells Claude what arguments to pass. This TypeScript example for a channel (an MCP server that pushes events into a session, in research preview) advertises a `reply` tool with two required strings:

```ts
mcp.setRequestHandler(ListToolsRequestSchema, async () => ({
  tools: [{
    name: 'reply',
    description: 'Send a message back over this channel',
    inputSchema: {
      type: 'object',
      properties: {
        chat_id: { type: 'string', description: 'The conversation to reply in' },
        text: { type: 'string', description: 'The message to send' },
      },
      required: ['chat_id', 'text'],
    },
  }],
}))
```

`chat_id` identifies the conversation and `text` holds the message. Import the schema from `@modelcontextprotocol/sdk/types.js`, and declare `tools: {}` in the `Server` capabilities.